`bearer` is the Claude Tag Bundle credential type for an API key or token sent in an HTTP header, and `basic` is the type for a username and password. In the Claude Tag API (beta, Claude Enterprise organizations only), a `bearer` credential's `auth` object has a `headers` list of `name` and `value` pairs. Each `value` is the full header value, scheme included. As a Python SDK argument, where `secret` holds the key:

```python
auth={
    "type": "bearer",
    "headers": [{"name": "Authorization", "value": f"Bearer {secret}"}],
}
```